Generic answers are what an AI such as Claude tends to produce when it has been told nothing about a person's work. Supplying background on that work, for example a role and a research area at the start of a literature review request, allows Claude to be more helpful. AI Fluency for Scientists (beta), a Claude Academy course, treats this practice as a key AI fluency skill and calls it giving AI the right context.